To learn where a Claude Tag Slack workspace gets its `model` or `reply_mode` setting, read the workspace's `sources` object in Terraform. Six settings levels can be named for either value, and they appear as the nested attributes `default`, `slack_channel`, `slack_default`, `slack_grid_channel`, `slack_parent_channel` and `slack_workspace`. The Anthropic Terraform provider exposes this information, read-only, through `items.sources.model` and `items.sources.reply_mode` on its `anthropic_beta_claude_tag_slack_workspaces` data source.